**Claude desktop app says `Gateway was unreachable`. What now?**

The message means that, at startup, the Claude desktop app couldn't reach the base URL configured for your LLM gateway, the proxy your organization runs in front of the model provider. Check the URL and network path with a one-token request sent straight to the gateway. Export `ANTHROPIC_BASE_URL` and `ANTHROPIC_AUTH_TOKEN` in a Bash or Zsh shell first:

```bash
curl -sS -w '\n%{http_code}\n' -X POST "$ANTHROPIC_BASE_URL/v1/messages" \
  -H "Authorization: Bearer $ANTHROPIC_AUTH_TOKEN" \
  -H "anthropic-version: 2023-06-01" \
  -H "content-type: application/json" \
  -d '{"model": "claude-sonnet-4-6", "max_tokens": 1, "messages": [{"role": "user", "content": "."}]}'
```

For a gateway that expects `x-api-key`, replace the `Authorization` header with `x-api-key: $ANTHROPIC_API_KEY`. A response containing a `content` field shows that the gateway is reachable and the credential works. An unknown-model error also confirms the URL and credential, while `401` means the credential was rejected.